**Design note: what a telemetry destination's spans contain**

When the Claude API exports traces to a telemetry destination (an OpenTelemetry collector endpoint registered for an organization), the destination's optional `traces` object governs what arrives. The object has four settings, `content_mode`, `enabled`, `endpoint_url` and `max_content_bytes`, and omitting it gives each one its default. `enabled` turns trace delivery on or off, starts as true on create, and doesn't accept null.

`content_mode` has two values. The default on create is `"metadata_only"`, and sending `null` in an update also sets it. In this mode a span carries identifiers, timing, status, token counts and similar metadata. Prompt text, completion text, and tool inputs and outputs are left out. This is enough for a team that charts timing and token use.

The value `"content"` exports that same metadata and adds message and tool content. It suits a team that wants to read what was sent and returned. One exception applies: an organization with a data-handling restriction, such as under HIPAA, can't choose `"content"`. For such an organization the API exports metadata alone, even to a destination that was already set to `content`.

`max_content_bytes` limits how many bytes of content a single exported span can hold. It accepts values from 1 up to the API's maximum. A value of `null`, or leaving it out on create, sets no bound of your own, so only the API's maximum applies. If you send a value that is too high, the error states the maximum.

```json
{
  "endpoint_url": "https://gateway.example.com",
  "workspaces": { "type": "all" },
  "traces": { "content_mode": "content", "max_content_bytes": 4096 }
}
```